# What Claude knows when a computer use task begins

At the start of a desktop task, a model such as Claude Opus 5.5 has some context from the Claude API and needs the rest from you. This passage separates the two for requests that declare `computer_toolset_20260801`.

The API contributes a system prompt generated for computer use. It is similar to the tool use system prompt, but it starts with these words:

> You have access to a set of functions you can use to answer the user's question. This includes access to a sandboxed computing environment. You do NOT currently have the ability to inspect files or interact with external resources, except by invoking the below functions.

That text doesn't replace yours. Whatever you pass in the `system` parameter is respected and used in constructing the combined prompt.

The task description is your responsibility. A well-defined task with explicit instructions for each step gets better results than a loose goal. "Open Firefox, go to the orders page, filter by last week, and export the table" gives Claude more to follow than "get the orders." For interactions that recur, example screenshots and tool calls from successful outcomes show Claude what a correct run looks like.

Account details are also yours to provide if the orders page sits behind a login. The username and password belong in the prompt, wrapped in XML tags such as `<robot_credentials>`. This step carries a warning: operating in applications that require login makes bad outcomes from prompt injection more likely, so Anthropic's guidance on mitigating jailbreaks and prompt injections should be reviewed before any credentials are supplied.